**Who actually gets blocked when Claude Tag is restricted by role**

With **Restrict to roles with Claude Tag access** turned on in an Enterprise organization, a member loses Claude in Slack only when none of their roles provides it. Someone in two groups, one whose custom role grants access and one whose role doesn't, stays allowed. Exclusion also takes a custom role, because User, Owner, Primary owner and every other built-in role include access automatically. The capability being checked in each case is named **Claude Tag in Slack**.